**What should this hash come out to?**

A lawn-care quoting app's developer has hashed the ECDSA public key used to check its Access Transparency records and needs a known-good value to compare with.

For the transparency log (beta, Compliance API), the current signing key has algorithm `ecdsa_p256_sha256` and has been signing since 2026-08-17. Its key hash, the 4-byte selector matching a key to a checkpoint's signature line, is `1dff5fe4`. Its published fingerprint is the SHA-256 of the DER `SubjectPublicKeyInfo`. This Python function takes the base64 `public_key` from a `log_keys` entry:

```python
import base64, hashlib

def is_current_ecdsa_key(public_key):
    digest = hashlib.sha256(base64.b64decode(public_key)).hexdigest()
    return digest == "1dff5fe420d49743fe444a04fc17f818eea856699dec2ebbc24df15602c74a58"
```

Compare all 64 hex digits. The key hash is just the fingerprint's first 4 bytes and is not an identity.